**Q: Am I right that the running summary in math-proof siege gets replaced every round instead of growing?**

A: Yes. The plan brief of the `/math-proof:siege` skill has the judge, the sub-agent that plans each round, rewrite the running summary from scratch into `DIR/round{r}_summary.md`, where DIR is the run directory and r is the round number. The summary must stay under 6000 words. The new text replaces the previous summary, and later rounds and the final proof assembly rely on it to know what came before. For that reason the brief tells the judge to carry forward everything that is still relevant, not only what the latest round added.